A site reliability engineer at a university sees her Terraform run fail with a 404 after she points a plugin marketplace lookup at another organization. The rules for `organization_id` in the `anthropic_beta_plugin_marketplace` data source of the Anthropic Terraform provider (public beta) narrow down the cause, and they depend on her key.

If it is a `read:org_audit` or `read:compliance_org_data` key created for all of a parent organization's linked organizations, a 404 comes back when the named organization is not a child of the key's parent, or when the Plugins API is not available in that organization.

Any other kind of key may pass only its own organization's ID in `organization_id`, and naming another organization returns a 404. One further condition applies: although the argument is optional in the schema, a key that has no organization of its own must always pass `organization_id`.